**Required and Available assignments for Claude for Intune**

Required and Available for enrolled devices are the two assignment options for deploying Claude for Intune, the managed Claude iOS app, to company-owned devices enrolled in Intune. The admin first adds the app as an iOS store app, then assigns it to user groups or device groups. Groups under Required get the app installed automatically. Groups under Available for enrolled devices install it themselves from Company Portal.